A car wash franchise keeps a checklist app for routine jobs, and its sysadmin wants to add one for updating the software that lets Claude reach the equipment-status server. There are two installs, and the order of tasks is unclear.

Upgrading an MCP tunnel in Claude Enterprise to a new release follows five steps:

1. Verify the release's signatures and provenance.
2. Rebuild any images that the team built itself, such as ones carrying a forward proxy's CA, and pin the new digests.
3. Prepare the release, with Helm or Docker Compose.
4. Apply the change.
5. Test the tunnel with a tool call.

The checklist runs once for each install of the tunnel stack, so twice here, and no file changes until the release passes verification. A research preview tunnel has its own checks to read before starting.